To debug odd replies, Gustavo wrote a logger that saves the unparsed HTTP body of each Claude call made by his newsroom's tools. Some tools are asynchronous and some are not. After upgrading the Anthropic Python SDK from `0.x` to v1, he has to revisit every line that reads those bodies.

His logger uses `.with_raw_response`, which returns new response classes in v1. For async calls, the `0.x` forms `.parse()`, `.text` and `.content` become awaited method calls. For sync calls, the `.text` and `.content` attributes become `response.text()` and `response.read()`.

```python
# response from an awaited async .with_raw_response call
parsed = await response.parse()  # was response.parse()
body = await response.text()     # was response.text
raw = await response.read()      # was response.content

# response from a sync .with_raw_response call
body = response.text()           # was response.text
raw = response.read()            # was response.content
```

In both styles, `.content` changes its name to `read()`.